**Q: I assume the claude-for-legal investigation skill is tuned to keep the pile small and only flag documents it's sure about. Is that right?**

No, it leans the other way. The internal-investigation skill in Anthropic's claude-for-legal employment-legal plugin tells Claude to run every document batch against seven documented "pull criteria", the tests that decide whether a document gets surfaced for the attorney. Meeting any one of them is enough. The skill says the criteria are intentionally set to pull slightly aggressively, on the view that surfacing a false positive is better than missing a significant item. One criterion works differently: the seventh covers a document that accounts mention but that has not yet appeared in the set, and it produces an evidentiary gap entry rather than a surfaced document.